`ce-project-tags-2026-10-09` must appear in the beta header of every request to the Admin API's project tag endpoints, which Claude Enterprise organizations use to label claude.ai projects for usage and cost reports. The feature is in beta. An SDK or the `ant` CLI sends the value for you, so no manual header is needed there. If you use either tool, it has to be the latest version.